A team that maintains Claude API clients in several languages will find the setting for forcing a tool call under different names. Capitalized `ToolChoice` is the form in Go and in C#, and `toolChoice` is the form in PHP and in Java. All of them refer to the API's `tool_choice` parameter, which is also how Python spells it. Forcing a call through it requires a model that accepts forced tool use, Claude Opus 5 being one.